The connector usage field `distinct_session_connector_used_count` appears in two objects of the Claude Enterprise Analytics API: `cowork_metrics` and `chat_cowork_unified_metrics.sessions`. In both, it can leave out many Cowork cloud sessions, meaning sessions that run in Anthropic-managed environments instead of on the user's machine. This limitation has no cutoff date and can lower the count for any day you query.